Behind a private markets fund sit accounting, reporting and investor servicing, and much of that work takes the form of documents: capital calls, distribution notices, capital account statements and the policies for handling them. One company that does this administration for asset managers and investors worldwide is Alter Domus. Anthropic's case study lists it as a large financial services firm in EMEA, with a workforce of more than 7,000 who review, create and edit such documents for much of the day.